root-cause-capa, the investigation skill in Claude for Manufacturing, tells Claude to begin by assembling the evidence window and verifying time alignment before anything else. If the clocks of the data sources cannot be aligned, the skill refuses to correlate across those sources. It then says which conclusions still survive; lot clustering is its own example of a result that does not depend on the clocks.